# On-call runbook: server-side failures from the Claude API

Use this runbook when an alert shows Claude API calls failing with status 500, 504 or 529, or when streamed answers break off partway.

**Step 1. Read the error type as well as the status.** A 500 with type `api_error` is an unexpected fault inside Anthropic's systems. A 500 with type `timeout_error` is a different problem, covered in step 3.

**Step 2. For `api_error`, look at the `x-should-retry` response header.** A value of `false` means that you should not send the request again. When the failures continue, contact support and include the request ID, which the error body carries in its `request_id` field.

**Step 3. For `timeout_error`, deal with duration.** Its usual status is 504, returned when a request times out while processing. The same type comes with other statuses too, for example a 500 when the server's time limit is reached before the response starts. Long-running Messages API requests should use the streaming Messages API.

**Step 4. For 529 `overloaded_error`, treat the condition as temporary.** High traffic across all users of the API can cause it. If the failing calls use structured outputs, which supply a JSON schema for the response, the 529 may instead mean that the API can't compile that schema right now. Retry those calls later.

**Step 5. For broken streams, look past the status line.** Streaming responses travel over server-sent events (SSE), and a failure can happen after the 200 has been sent. It shows up as an error event inside the stream, outside the normal HTTP error mechanisms. The SDK makes no retry for it, so confirm that the application code catches it.